Asking Claude "Who's in my family?" or asking about a grandparent is the final step in setting up one genealogy plugin from the Claude marketplace. Before that question, the user presses Add, follows it with Connect, and starts a new chat in which to ask it. That order of steps comes from the listing for AncestralFire.